**Q: Our dashboard displays each chat's context size. With threshold compaction enabled, will `/v1/messages/count_tokens` report the compacted size or the raw transcript?**

The token counting endpoint on the Claude API takes into account any `compaction` blocks that already sit in the messages you send, so it tells you the conversation's effective size after past compactions. A `compaction` block holds the summary that threshold compaction (beta, header `compact-2026-01-12`) produces once input tokens reach your trigger.

What the endpoint won't do is start a fresh compaction. Even if the conversation you count is over the trigger, no new summary is written. Your dashboard can therefore poll `/v1/messages/count_tokens` to show how large the context is after earlier summaries, without causing another one.